An organization deciding how to protect minors who use its product built on Anthropic's API(s) can start from four suggested measures. It can verify age, moderate and filter content, monitor and report potential issues, and offer minors educational resources and guidance. Other measures are possible too, since these four are examples and not a closed list. Anthropic names them as additional technical measures in its Guidelines for Organizations Serving Minors.